Matching live preview text to its finished message in Claude Managed Agents event deltas (beta) takes only one identifier, for example `sevt_01abc...`. That value stays identical from the announcement, through every fragment, to the buffered message. It appears under three field names: `event.id` on `event_start`, `event_id` on each `event_delta`, and `id` on the buffered `agent.message`.